Developers at an insurer complained that Auto mode in Claude Desktop's Code tab had begun stopping for approval, and sometimes refusing actions outright. Their administrator, Malik, routes model traffic through a gateway in a third-party (3P) deployment and had set `inferenceGatewayAutoModeServerChecks` to `false` some time ago.

Claude Desktop v18.57950.1 (2026-12-08) marked this as a breaking change. It applies to Auto mode in Code where Anthropic has ended its built-in check. There, if `inferenceGatewayAutoModeServerChecks` is `false`, or if the provider's check can't pass the gateway, Code asks people to approve risky actions or refuses them.

The fix has an order. Malik first lets the provider's check pass his gateway, and then removes the `false`. Removing the value alone would not help while the gateway still stops the check.